**Duplicate email address during Zoom user provisioning**

An email address that already exists blocks the creation of a new Zoom user with that address. A provisioning script can respond by working with the existing user or by choosing another email. The partner-built Zoom plugin covers this case in its guide to creating a user and then a meeting, where the cause "User email already exists" is matched to the error 409 Conflict.